A trainee analyst sees a notice that someone failed to log in and cannot tell whether it matters. Anthropic's security team describes this as a problem any analyst recognizes: alerts arrive as isolated signals. A failed login attempt, an unusual API call or a configuration change is just noise without context. CLUE Triage, the first-pass alert sorter in Anthropic's CLUE detection and response platform, addresses this through enrichment, in which Claude uses tools to add information from Anthropic's internal systems. The added context covers who the user is, what they were working on, and whether the activity matches patterns from their team. With it, Anthropic says, clear signals emerge. Jackie Bow, technical lead of the team that built CLUE, explains: "That internal context is the missing piece that really helps alerts be contextualized for your environment."